**Steering generated interview questions away from yes or no**

To get questions that lead an interviewee to reflect, assess themselves, and share particular examples or anecdotes, a prompt can name both the wanted and the unwanted kinds. The unwanted kinds here are questions answerable with yes or no and questions with obvious answers. This pairing of an exclusion and a preference appears in the system prompt that the Claude Cookbook's Deepgram notebook, published April 10, 2024, sends to `claude-opus-5-5` through the `system` parameter of `client.messages.create` in the Anthropic Python SDK.